**Telling the grader what a good meal plan contains**

A one-day meal plan in Claude Academy's "Claude with Amazon Bedrock" course is expected to state total daily calories, break down macronutrients, and list meals with exact foods, portions and timing. To steer grading toward requirements like these, write them out as a string and pass it to the `run_evaluation` method of the course's Python `PromptEvaluator` class, using the argument named `extra_criteria`:

```python
results = evaluator.run_evaluation(
    run_prompt_function=run_prompt,
    dataset_file="dataset.json",
    extra_criteria="""
    The output should include:
    - Daily caloric total
    - Macronutrient breakdown
    - Meals with exact foods, portions, and timing
    """
)
```